# How to enforce Claude Code policy on Windows machines that also run WSL

Managed settings are the values through which an organization sets policy for Claude Code. On Windows there are three local places to put them, and only two are suitable for enforcement.

**Step 1: Pick an admin-only location.** One option is the registry key `HKLM\SOFTWARE\Policies\ClaudeCode`. It works with any API provider and resists tampering because writing to it requires admin privileges. The macOS counterpart with the same properties is the `com.anthropic.claudecode` plist. The other option is the file `C:\Program Files\ClaudeCode\managed-settings.json`.

**Step 2: Keep enforcement out of HKCU.** Claude Code also checks `HKCU\SOFTWARE\Policies\ClaudeCode`, but this user registry key has the lowest priority of all managed sources and can be written without elevation. Use it only as a convenience default.

**Step 3: Cover WSL.** By default, Claude Code running in WSL reads only the Linux path `/etc/claude-code`, so Windows policy does not reach it. You can place a file at `/etc/claude-code/managed-settings.json`, the location used on both Linux and WSL. Alternatively, extend the Windows policy to WSL on the same machine by adding this setting to either admin-only Windows source, meaning the HKLM key or the file under `C:\Program Files\ClaudeCode`:

```json
{
  "wslInheritsWindowsSettings": true
}
```

**Step 4: Account for other machines.** If the fleet includes Macs and you deliver policy by file, their path is `/Library/Application Support/ClaudeCode/managed-settings.json`.